**Q: I wrote a browser driver for the Python SDK's browser toolset, and I assumed I could hand it to Managed Agents like any other tool. How do I attach it?**

You can't. Managed Agents doesn't offer the browser and computer use SDK toolsets, in either Python or TypeScript. These beta toolsets, which connect Claude to a browser or desktop that your driver operates, are built for the Messages API. Pass your toolset instance in `tools` and let the SDK's tool runner handle the agentic loop. Here `client` is your Python SDK client and `browser` is your toolset instance:

```python
runner = client.beta.messages.tool_runner(
    model="claude-opus-5-5",
    max_tokens=1024,
    tools=[browser],
    messages=[{"role": "user", "content": "Read the heading on example.com."}],
    stream=True,
)
for stream in runner:
    print(stream.get_final_message())
```

Writing your own loop against the Messages API is also an option.